`resource_links` is an optional field on `task_notification` messages, added in version 0.3.257 of the Claude Agent SDK for TypeScript. It applies to an MCP tool call that was automatically moved to the background and then completed, and it lists the files that the call returned by reference. To connect the notification with the original call, the host application joins the two via `tool_use_id`.